**What must be in place before compacting off the conversation's path?**

Two things need checking before a Claude application moves its summary request onto a separate thread: that the chosen model is one of the select models supported, and that the required beta header is sent. The capability is a Messages API beta named background compaction, and the header it depends on is `compact-2026-09-04`. In Python with Claude Opus 5.6, where `executor` is a `ThreadPoolExecutor` and `history` is the message list:

```python
pending = executor.submit(
    client.beta.messages.create,
    model="claude-opus-5-6",
    max_tokens=16000,
    betas=["compact-2026-09-04"],
    messages=history.copy(),
    compaction={"type": "summarize"},
)
```